A language-learning app with a Claude Console organization wants a finance table with one detailed line per day, showing where each charge arose and what kind it was. The developer has been reading figures off Console screens by hand.

The cost endpoint of the Usage and Cost Analytics API (beta) returns that breakdown in one query. With an Admin API credential and the Python SDK:

```python
client = anthropic.Anthropic()

rows = client.beta.organization.analytics.cost.list(
    starting_at="2026-09-01T00:00:00Z",
    ending_at="2026-09-08T00:00:00Z",
    time_bucket_width="1d",
    group_by=[
        "workspace_id",
        "model",
        "service_tier",
        "context_window",
        "inference_geo",
        "cost_type",
        "token_type",
    ],
    limit=1000,
)

for row in rows:
    print(row.starting_at, row.group.workspace_id, row.group.cost_type, row.cost.amount)
```

`time_bucket_width="1d"` yields daily rows, and `row.starting_at` identifies the day. Dimensions come from `row.group` and the money from `row.cost.amount`. `limit` sets only the page size, because the SDK fetches remaining pages during the loop.